Only one blue appears on the deal flow digest slide: `2B5797`, a muted shade reserved for the links to S&P Capital IQ deal profiles. The base colors are neutral. White `FFFFFF` is the background, near-black `1A1A1A` fills the header bar and colors primary text, medium gray `6B6B6B` serves labels, the footer and other secondary text, light gray `D0D0D0` draws borders and dividers, and off-white `F5F5F5` fills stat cards and alternating table rows. S&P Global's funding-digest skill calls this palette "Monochrome Executive."